**Access Transparency shows nothing for data in our own bucket. Broken?**

*We moved a Claude Platform workspace to customer-owned storage for Enterprise Frontier Safeguards, and I expected Access Transparency entries about that data. Did I misconfigure something?*

The absence alone doesn't point to a mistake. Access Transparency is the feature that records when Anthropic personnel access your data, and it does so for everything within its coverage. On Claude Platform (the Claude API, set up in the Claude Console), data held in customer-owned storage has no Access Transparency record. Enterprise Frontier Safeguards (EFS), which is in beta, writes its Sealed Safety Data (your encrypted prompts, responses and model reasoning) to storage that you own, so expect no entries for that data.